The payables group in the BILL integration for Claude contains six tools, all sharing the `payables_` prefix:

```
payables_find_payment_by_confirmation
payables_get_bill
payables_get_payment
payables_list_bills
payables_list_payments
payables_list_recurring_bill_templates
```

Three of the names use "list", two use "get" and one uses "find". Like the rest of the BILL integration, these tools have read-only access and run as the signed-in user.